**What gets checked on the timecards**

Amara runs a home-cleaning service and asks whether anything looks off in this week's timecards. The payroll-prep skill in Anthropic's small-business plugin calls this step, flagging anomalies, its core. Each flag that Claude raises gives the person's name, the date and what specifically looks wrong. The check looks for:

- missing punches and shifts with no clock-out
- overtime above the person's normal pattern, with both numbers
- zero hours for someone who normally works
- hours well above what the schedule called for
- rate changes since the last run
- duplicate or overlapping entries
- PTO (paid time off) taken beyond the available balance
- someone paid last period who is missing from this one
- a new person with no hire record

If one cleaner's Thursday was entered twice, Amara would get a flag naming that cleaner, the date and the duplicate.